A two-person team selling a route-planning tool is budgeting for separate projects: one map interface for Claude and another for every other AI assistant that their customers use. Where those assistants support MCP Apps, separate projects aren't needed.

An MCP App is interactive UI rendered by an MCP server inside a conversation, built with the MCP Apps SDK. One codebase can run in Claude and in other hosts that support MCP Apps. One thing that differs between hosts is `ui.domain`, the `Resource._meta.ui.domain` field that names the sandbox origin the app is served from, because each host defines its own format for it. Claude's format is the first 32 hex characters of the SHA-256 of the server URL followed by `.claudemcpcontent.com`. The team can share its code across hosts and supply each host's `ui.domain` in the format that host defines.